**We run sessions in a self-hosted environment on Claude Platform on AWS. If I block the session write actions for a role, is it truly unable to affect a session?**

Not entirely. Denying these four IAM actions blocks every write route under `/v1/sessions`:

```text
aws-external-anthropic:CreateSession
aws-external-anthropic:UpdateSession
aws-external-anthropic:ArchiveSession
aws-external-anthropic:DeleteSession
```

Your setup is the exception, though. `ProcessEnvironmentWork` is the action that lets a self-hosted sandbox worker poll for, acknowledge, heartbeat, stop and post results on environment work items. A principal holding it can still stop a session running in a self-hosted environment despite those four denies. Grant `ProcessEnvironmentWork` only to principals that run self-hosted environment workers.